Context Gathering is Stage 1 of the doc-coauthoring skill, a three-stage workflow for writing documents with Claude that Anthropic publishes in its anthropics/skills GitHub repository. The skill states the goal of the stage as follows: "Close the gap between what the user knows and what Claude knows, enabling smart guidance later." During this stage the user provides relevant context and Claude asks clarifying questions, ahead of the later stages of Refinement & Structure and Reader Testing.